A greeting-card startup keeps a shared request template with three knobs that an early engineer tuned to make verses feel more or less surprising. Nobody remembers why the numbers were chosen. Now the team is moving the verse writer to Claude Fable 5.2 (`claude-fable-5-2`) and wonders which of the old values to carry over.

None of them should go along. Those knobs are the sampling parameters `temperature`, `top_p` and `top_k`, and requests to Claude Fable 5.2 should omit all three. Certain values of them make the API return a 400 error, so leaving them in the template risks failed requests. The clean change is to delete the three fields from the request body for this model. Anyone who needs to know exactly which values get rejected can find them in Anthropic's "Sampling parameters" guidance.